**Design note: a small eval for preserved-thinking fixes**

**Problem.** On Claude API models with preserved thinking (for example Claude Fable 5.2, Opus 5.5+ and Sonnet 5.5+), editing content already sent invalidates the `thinking` blocks after the edit. We call that a break. Some fixes for breaks also affect behavior, so a lower break share alone does not show that such a fix is safe. We have no existing eval.

**Data.** Freeze 20-30 real conversations from our captured traffic.

**Judgment.** Score each conversation by whichever method is cheapest for the workload: golden outputs to diff against, a short rubric, or an automated checker.

**Runner.** It replays one configuration at a time and prints the pass rate next to the share of conversations with a break, so quality and preserved reasoning are read together.

**Baseline.** Before any change we record three things: break share, the distribution of first-break turns, and replayed-thinking coverage, meaning how much of the slice actually sent thinking back. Coverage is needed to interpret a clean result. If thinking was replayed on most turns and nothing was dropped, the audit ends with "no changes recommended", which is a successful outcome.

**Order of work.** Causes are ranked by turns of reasoning lost. Each gets its own diff, with break share and first-break turn measured before and after. A behavior-affecting diff without an eval is tagged "needs an eval", safety fixes aside.

**Final change.** The production value of `prefix_mismatch_behavior` ships last and separately, once the replayed slice shows no new dropped blocks for any cause we fixed.